A university's web administrator keeps a spreadsheet of site addresses that should be added to the department's Claude Tag setup, and she would rather have Python add each row than track them by hand. The matching resource in the Anthropic Python SDK is `client.beta.organization.claude_tag.bundles.domains`, which is in beta and manages the domains of a Claude Tag bundle, the organization resource identified by `bundle_id`. Adding one is `create`: it sends POST /v1/organizations/claude_tag/bundles/{bundle_id}/domains and returns a `BetaClaudeTagBundleDomain`. The same resource also has `retrieve`, `update`, `list` and `delete`, so later corrections can be scripted as well. Here `client` is the SDK client and `params` holds the request parameters for one domain:

```python
domain = client.beta.organization.claude_tag.bundles.domains.create(
    bundle_id, **params
)
```